`allowed_hostnames` and `private_hostnames` both carry the same name when self-hosted Claude Managed Agents is set up to reach a Model Context Protocol (MCP) server by a private hostname. The two lists sit under `mcp:` in the settings file:

```yaml
mcp:
  allowed_hostnames:
    - mcp.internal.example.com
  private_hostnames:
    - mcp.internal.example.com
```

Apply the change after saving the file. This configuration is only for hostnames whose DNS records are under your control, since the controller of those records can point your server at other private addresses in your network.